**What's an example of a skill that should ship with a script?**

The skill-creator guide in Anthropic's plugin-dev plugin (anthropics/claude-plugins-official) uses a `pdf-editor` skill as its example when it covers planning a skill's reusable contents. The skill handles queries like "Help me rotate this PDF." Analyzing that request shows that rotating a PDF requires re-writing the same code each time. A `scripts/rotate_pdf.py` script would therefore be helpful to store in the skill.

This matches the guide's general rule for the `scripts/` directory, which holds executable code: include a script when the same code is being rewritten repeatedly or when deterministic reliability is needed.